Back from a trade fair, a sales representative named Tobias wants to see what he spent on the company card, locate a hotel receipt, and find the address of his receipt inbox, which he has forgotten. His employer issues cards through Pliant, a corporate card and spend management platform, and the Pliant connector for Claude handles all three needs. Its Spending feature lets users explore transactions, account activity and trends, which answers his first question. Its Receipts feature lets users find receipts and get their receipt-inbox address, which answers the other two. Tobias asks for each in Claude. What he can see depends on his job in the system, because Claude only accesses data permitted by his Pliant role.